**An instrumented app goes quiet when Claude Code runs it**

Felix builds a payments service that reports its own telemetry. Launched from his shell, it picks up the exported collector address and its data arrives. When Claude Code starts the same service through the Bash tool, the collector gets nothing from it.

Claude Code doesn't pass `OTEL_*` environment variables to the subprocesses it spawns. That includes the Bash tool, hooks, MCP servers, and language servers. An OpenTelemetry-instrumented application run through the Bash tool therefore doesn't inherit Claude Code's exporter endpoint or headers.

Felix fixes it by setting the variables directly in the command, where `./my-service` stands for his own program:

```bash
OTEL_EXPORTER_OTLP_ENDPOINT=http://localhost:4317 \
OTEL_EXPORTER_OTLP_HEADERS="Authorization=Bearer your-token" \
./my-service
```

This step matters only if the application needs to export its own telemetry.